**Where a commercial contracts practice profile is stored and how an old one carries over**

A profile left in the old cache location, `~/.claude/plugins/cache/claude-for-legal/commercial-legal/*/CLAUDE.md`, gets copied to the config location first, provided no file exists there yet. That config location, where completed practice profiles are written, is `~/.claude/plugins/config/claude-for-legal/commercial-legal/CLAUDE.md`. The profile's headings follow the template at `${CLAUDE_PLUGIN_ROOT}/CLAUDE.md`. All three rules come from the cold-start-interview skill, the setup interview of the commercial-legal plugin in Anthropic's claude-for-legal repository.